Ten minutes before a meeting, a sales manager wants to see last quarter's orders by country. She cannot write database queries and has no idea where the order figures are stored.

With the Millentic connector for Claude, she can ask in plain language and get an answer from live data. Millentic's listing in the Claude marketplace describes four steps that Claude takes. It finds the right tables, builds the query, checks that query, and then shows the result.

The result appears directly in the conversation, in one of three forms: a table, a pivot or a chart. For the sales manager, this means that the question and its answer stay in the same place, and that locating the tables and writing the query fall to Claude. Using the connector requires a Millentic account.